**Pull request description: expose response fields so the Claude eval can report cost**

*An illustrative pull request for a translation service that calls Claude through Claude Platform on AWS.*

**Problem.** The service's entry point is a streaming proxy that forwards text to the client and surfaces nothing else. Our eval runner, the script that sends each test case through the service, therefore never sees `model`, `usage` or `stop_reason`. The eval report depends on those three values being recorded for every case. Without them it can't work out cost, and it can't mark truncated outputs.

**Change 1: proxy.** The proxy's final event gains `model`, `usage` and `stop_reason`. The edit is small and additive, so the existing fields of the event stay as they are.

**Change 2: runner.** The runner reads the three fields from the final event and stores them with each case's result.

**Change 3: judge.** The grader asks a model to score each translation. The first draft of that judge call used the first-party Anthropic API. It now uses the client class and model-ID format for Claude Platform on AWS, because judge calls must match the app's provider like any other runner code.

**Before the first full paid pass.** We built the runner, grader and case set against the eval health checks and will run those checks once more on the finished eval:

- task design
- harness design
- metrics hygiene
- grader design
- whether the eval can detect the change we are testing, which is a prompt rewrite

Reviewers who bring an existing eval from another team should verify it with the same five checks.